# Troubleshooting: a scheduled task changed after migrating Claude Desktop to Claude Enterprise

These entries cover scheduled tasks in the Claude tab for users whose Claude Desktop was migrated from a cloud provider, known as Claude (third-party), to Claude Enterprise. Claude Desktop can move switched-on tasks to the cloud for users who can run tasks there, unless the organization has the HIPAA configuration applied.

**"My task runs in the cloud now, and I never agreed to that."**
This is expected. Claude Desktop performs the move in the background without prompting, so the change shown in the app afterward is the first sign of it.

**"The permission mode says Automatically approve, but it said Manually approve earlier."**
A migrated task that uses folders or files on the computer arrives as **Manually approve**. On moving to the cloud it becomes **Automatically approve**, provided the organization allows that mode.

**"A cloud run can't get to my files."**
Runs depend on Claude Desktop on the user's computer to reach the task's folders, and it must be open. With that connection, a run can read and modify files in those folders and execute commands on them in the computer's sandbox. Anthropic receives the contents of any file that the run reads.

**"The task stopped running, and the copy on my computer is paused."**
Ask an admin whether the **Scheduled tasks** toggle in **Organization settings > Capabilities** was switched off after the task moved. In that case moved tasks stop and their local copies remain paused. While the toggle is off, members can't use tasks that run in the cloud on a schedule or from a webhook, from either Claude or Claude Code. Switching it off before users first sign in to Claude Enterprise is the way to keep tasks on the computers.